**S3 default encryption for customer-owned storage in Claude's EFS: key ID, alias, or what?**

Use the key ARN. With Enterprise Frontier Safeguards (EFS, in beta), customer-owned storage keeps a workspace's Sealed Safety Data in your own Amazon S3 bucket, and that bucket's default encryption must name its KMS key by the key's ARN. Three other ways of identifying the key each cause **Test setup**, the check in the Claude Console's **Connect storage** dialog, to fail:

* an alias name
* an alias ARN
* a bare key ID

This matters mainly when you create the bucket with your own tooling. The CloudFormation or Terraform setup file from the dialog already names the key by its key ARN.